A tax attorney adding a new plugin notices that the project's master list is not in alphabetical order. Tidying the whole list while she is there seems helpful.

She should ask first. `anthropics/claude-plugins-official` layers a set of marketplace invariants, rules numbered I1 to I11, on top of the schema check, and they apply to `anthropics/claude-for-legal` too. Invariant I1 says that the `plugins[]` array in the marketplace manifest should be alpha-sorted by name, ignoring case.

In claude-for-legal, however, I1 is currently a known warning. The array in `.claude-plugin/marketplace.json` is kept in a curated display order, so the unsorted state is deliberate. The repository's `CLAUDE.md` gives the instruction directly: "If you add a plugin, ask before re-sorting the whole array."